**My understanding is that Franklin Templeton Funds and Insights leans toward recent research, a few months' worth, and shows where its answers come from. Is that right?**

That is right on both counts, going by the connector's Claude marketplace listing. It says insights coverage is "currently focused on the last three months," so the published Franklin Templeton investment insights you can search are centered on that recent window. The word "currently" matters, since the listing describes the coverage as it stands. On provenance, the listing says that responses provide available source links, dates and disclosures. Those are supplied where available, which lets you see when a piece was dated and follow the link to the original.